**Q: I heard that DXC got claims intake backlogs down from days to minutes using Claude. Is that right, and why would the speed matter so much?**

That's right, according to Anthropic's case study on DXC Technology. For carriers running claims through DXC's platforms, intake backlogs of claims documents that used to run days now take minutes or less, and Claude classifies an incoming document in under a second. The case study gives two reasons the speed matters. Faster settlement means lower claim severity, since claims that take longer to settle cost more. It also lets the carriers' adjusters focus their judgment where it matters rather than spreading it across everything.